According to its description, the Code w/ Claude 2026 session "Where code meets court: AI at the legal-technical frontier" sees two results of patent law's double demand, which is legal research across millions of documents combined with technical comprehension of novel inventions. The first is "a profession undergoing more radical change than any other." The second is a wealth of engineering problems at the frontier of what is possible with large language models (LLMs).